The Claude Code extension for VS Code gained a redesigned chat panel and a redesigned sessions list, according to an entry in Anthropic's changelog dated December 7, 2026. The entry described both changes as one option that users can switch the extension to, and it gave that option the name New Look.